An aquarium-supply shop asks Claude for Python that charts customers' water-test readings, then runs that text on its own server and pastes any errors back by hand.

The code execution tool on the Claude API removes that loop. Claude runs Python and Bash in a secure, sandboxed container inside the API conversation. There it can analyze data, perform complex calculations, process uploaded files, create visualizations, generate and edit files, and iterate on a solution. With the Python SDK:

```python
client = anthropic.Anthropic()

response = client.messages.create(
    model="claude-opus-5-6",
    max_tokens=4096,
    messages=[{"role": "user", "content": "Calculate the mean and standard deviation of these pH readings: [7.1, 6.9, 7.4, 7.0]"}],
    tools=[{"type": "code_execution_20250825", "name": "code_execution"}],
)
```

One property to know when adopting it: the tool is not eligible for zero data retention (ZDR), because container data is retained for up to 30 days.